**Q: For a layout bug, I assume I should give Claude Code a screenshot and also spell out exactly what's off. Correct?**

Correct. Anthropic's article "How to scale agentic coding across your engineering organization" recommends both for UI issues: take screenshots and describe precisely what is wrong. Its example prefers "the login button extends 20 pixels beyond the container border on mobile screens" to "the button looks weird." The article also advises stating expected versus actual behavior clearly, and it illustrates this with an API bug: "Expected: API returns 200 status with user data. Actual: Returns 401 with 'invalid token' message."